Archiving an agent or an environment in Claude Managed Agents is a permanent operation. Once either resource has been archived, new sessions cannot reference it, and the action cannot be reversed to make it available again. The permanence matches that of session archiving, which makes a session read-only and likewise offers no unarchive.